**Q: What does the `/claim-chart` skill in Anthropic's claude-for-legal repo actually do?**

It builds or reviews an element chart, meaning a chart that breaks a claim into its elements and maps each one against a target. The skill belongs to the litigation-legal plugin in the GitHub repository anthropics/claude-for-legal and covers two kinds of chart. One is a patent claim chart, which can address infringement, invalidity, or review of an existing chart. The other is a civil element chart for any cause of action or defense. Every cell is pin-cited, so each mapping points to its specific support. The skill treats gap detection as its priority output.